Priya's platform team at a retailer looks after dozens of MCP servers written by other departments. Each time she wants schema checks or logging on requests, she has to ask every owner to change their code. What she needs corresponds to a goal of the MCP Interceptors Working Group: a common interceptor sidecar runtime. Interceptors are a planned MCP primitive that validates or transforms context operations such as tool calls and resource reads. The group's charter, dated 2026-04-21, lists this runtime as a success criterion and states its purpose: platform teams could deploy interceptors without modifying individual MCP servers. The runtime's status in that charter was Ideating, with no target date and its champion still TBD, so Priya should regard it as a stated aim and not plan a rollout around it yet.